**A signed-in Claude Code session that exits with an error at launch**

When Claude Code quits with an error as it starts, and the developer had signed in with `/login` through the company's SSO, one cause to check is connectivity to the organization's self-hosted gateway. Exiting at startup is the defined behavior for signed-in sessions that cannot reach their Claude apps gateway.